**We identify callers by email on self-hosted Claude Managed Agents. If I flip `stable_subject` to `true`, the server verifies that emails are unique and permanent, doesn't it?**

It doesn't verify anything. `stable_subject: true` in an `auth.issuers` entry is your own confirmation that the identity provider never changes a person's value of the subject claim and never hands that value to someone else. If your provider lets addresses change or be reassigned, you can't make that confirmation, so leave the default of `false`.

With `false`, agent tokens leave out the `actor_sub` and `actor_iss` claims. The field comes into play only when `subject_claim`, the claim that identifies the caller, names something other than `sub` or `oid`. With either of those two, `stable_subject` doesn't apply.